**Why the same prompt is billed twice when resuming output**

Paying for one prompt's input tokens two times is the price of finishing a truncated response across two Claude API requests on legacy Claude Haiku 4.5. The second request has to carry the original prompt again, followed by the partial answer as an assistant message, and the model reads the prompt afresh. A Claude Cookbook notebook published May 8, 2024 warns of this double charge. The approach behind it is assistant prefill, which Claude Opus 5.5, Claude Sonnet 5.5, Claude Fable 5.1 and Claude Haiku 5.5 reject with a 400.